Reviewing a pull request for a warehouse-inventory assistant, a developer finds a comment listing names like `files.get`, `files.delete` and `messageBatches.list`. He wants a quick way to tell which of them can change something and which only look.

These are IAM permissions from the `claude.googleapis.com` service, which governs Claude Models on Google Cloud (Anthropic managed). Their short form is `resource.verb`: in `messages.create`, the resource is `messages` and the verb is `create`. The read-only permissions are those whose verb is `get` or `list`, so `files.get` and `messageBatches.list` only read, while `files.delete` falls outside that group.

There are 74 permissions spread across 118 routes, and one permission can authorize several routes. A listed route isn't a promise of access, though. Some routes might not be available to his organization, so he checks which features are available before building on one.